A 400 error on a fallback retry often traces back to one setting carried over from the first attempt. Claude Platform's client-side fallback middleware, in beta, resends a refused request to the developer's listed fallback models with the original settings intact, and a fallback model doesn't necessarily accept all of them. A frequent culprit to look for in the original request is fast mode, written as `speed: "fast"`.